**DCF-specific bugs that audit-xls checks for?**

For a discounted cash flow (DCF) model audited at model scope, meaning the whole workbook, the audit-xls skill in anthropics/financial-services (earnings-reviewer plugin) lists five type-specific bugs for Claude to look for:

- The discount rate is applied to the wrong period, mid-year versus end-of-year.
- Terminal value is not discounted back.
- WACC, the weighted average cost of capital, uses book values instead of market values.
- Free cash flow includes interest expense, when it should be unlevered.
- The tax shield is double-counted.